Custom code that reads AWS keys and passes them around has crept into a Go microservice that writes delivery-delay notices for a grocery courier. The developer would rather delete it while connecting Claude Opus 4.6 on Amazon Bedrock through US regions.

Anthropic's Go SDK has a `bedrock` package whose `WithLoadDefaultConfig` option relies on the default AWS credential provider chain. The `us.` prefix in `Model` picks the US regional endpoint of `bedrock-runtime`, and the request must go to a region it covers, such as `us-west-2`:

```go
import (
	"context"

	"github.com/anthropics/anthropic-sdk-go"
	"github.com/anthropics/anthropic-sdk-go/bedrock"
)
// ...
	client := anthropic.NewClient(
		bedrock.WithLoadDefaultConfig(context.Background()),
	)

	message, _ := client.Messages.New(context.Background(), anthropic.MessageNewParams{
		Model:     "us.anthropic.claude-opus-4-6-v1",
		MaxTokens: 256,
		Messages: []anthropic.MessageParam{
			anthropic.NewUserMessage(anthropic.NewTextBlock("Draft a notice: order 20 minutes late")),
		},
	})
```

Models numbered 4.6 or lower don't support API version `2026-10-21` on Bedrock, which the latest SDK sends by default. Pin an earlier major version to avoid 400 errors.